**An empty base URL in your launcher**

If a script that launches self-hosted Claude Managed Agents (beta) sandboxes finds `ANTHROPIC_BASE_URL` unset, check the poller's host, because the variable arrives only when you set it there. The identifiers are different: `ANTHROPIC_WORK_ID`, `ANTHROPIC_SESSION_ID`, and `ANTHROPIC_ENVIRONMENT_ID` are supplied for you, along with `ANTHROPIC_ENVIRONMENT_KEY`, which should stay on the host. All four of those come from the `ant` CLI poller, started as `ant beta:worker poll --on-work`.